When a new model is released, its public scores reveal little about how it handles one scientist's tasks. A personal benchmark lets that scientist tell in minutes whether the model is better at their work, and the measurement can be repeated. Deciding ahead of time how to act on an improvement is part of the method. Claude Academy's beta course AI Fluency for Scientists teaches it under "Set benchmarks for the progress that matters to you."